**Paging through all events of a Managed Agents session**

A session's events can span more than one response. To collect them all through the Claude Managed Agents beta API, call `GET /v1/sessions/{session_id}/events`, take the cursor from the response, and repeat the request with that cursor in the `page` query parameter. Stop once the cursor comes back null, which signals that no results remain. The cursor is an opaque string, for example `page_MjAyNS0wNS0xNFQwMDowMDowMFo=`, and List Events returns it in the field `next_page`.